A small robotics lab keeps its code on Gitea. Ingrid, a graduate student there, wants Claude to keep her branch free of merge conflicts while labmates land their own changes.

Claude Code's `/ship` command helps in part. On Gitea, Azure DevOps Server, or GitLab under a subpath, she has to open the pull request herself. She commits on a branch other than the default branch and pushes from her shell:

```
git push -u origin <branch>
```

She opens the pull request on the host, then types `/ship` at the Claude Code prompt (v2.1.348 or later), or `/steward` if Claude has already reviewed the change.

The watch, Claude's ongoing work on the pull request, can resolve conflicts and push on these hosts. It can't see checks or comments, so those stay with Ingrid. She should run it only where she trusts everyone who can merge to the base branch or push to hers.